**What happens when your organization can't use the model you named**

Access to a model on Claude Models on Google Cloud (Anthropic managed) is tied to your Anthropic organization, and each Google Cloud project has its own. If the `model` value in a request points to something that organization lacks access to, the call fails even when the ID is a real one. Error handling should look for status 404 and the type `not_found_error`.